Suppose a product change has made an article's steps out of date, or someone has found a better workaround or solution than the one documented. Or the article is largely correct but lacks one detail, or customer feedback shows confusion over a particular section. In each of these four cases the existing knowledge base article should be revised instead of a new one being written. That is the "update existing" rule in `/kb-article`, a skill from Anthropic's customer-support plugin in the knowledge-work-plugins repository.